**Reading Versus Writing in the Roam Research Connector for Claude**

The Roam Research connector, listed in the Claude marketplace, offers 20 tools for working in graphs of the Roam Research note-taking tool. Its capabilities fall on two sides, finding information and changing it, and the tool names can be sorted the same way.

**Finding information.** Claude can read and search a user's pages, blocks, daily notes, comments and backlinks. Two query styles work across the graph: structured queries and Datalog queries. Ten tools have names that point to retrieval, listing, search or querying:

- `get_page`, `get_block`, `get_backlinks`, `get_comments`, `get_graph_guidelines`
- `list_graphs`
- `search`, `search_templates`
- `roam_query`, `datalog_query`

**Changing information.** Claude can create pages, blocks and daily-note entries and edit them, add comments, and reorganize blocks. For a user's encrypted graphs, the listing says that Claude can append or capture information. The other ten tools have names that point to creation, change, removal or setup:

- `create_page`, `create_block`
- `update_page`, `update_block`, `move_block`
- `delete_page`, `delete_block`
- `add_comment`, `append_to_daily_note`
- `setup_new_graph`

**Where the two sides meet.** Pages and blocks each have get, create, update and delete tools, and blocks alone have a move tool. Comments appear on both sides, as `get_comments` and `add_comment`. Backlinks appear in one tool name, `get_backlinks`, and daily notes likewise in one, `append_to_daily_note`.